**A page Claude is filling out needs my API key. Is there a way to hand it over without it landing in the conversation?**

Yes, on many sites. In the built-in browser, Claude can ask for an API key, a PIN, or a security answer through a secure form that is designed to keep what you type out of your chat.

There are three limits. First, if the site shows the value or keeps it on the page, Claude may be able to read it there. Second, the form isn't available on every site. Third, PINs, security answers, and API keys need the latest version of Claude Desktop, so update the app if you are on an older release.